Access requirements on the Claude API are conditions, such as a region restriction or identity verification, that can block a request to a model the organization can otherwise use. A request stopped this way returns 403 Forbidden with the type `permission_error`. Read the error message first, because it says what to do. The case differs from a model that the organization cannot use at all, which normally returns a 404.